Every request from a landscaping-quote app's new automation script is being refused, even though the developer supplied the Admin API key she uses for other administrative work. The script is meant to list the connections that let Claude Platform reach her company's MCP servers.

The credential is the problem. MCP tunnels on Claude Platform, a research preview, are managed through the Tunnels API at `/v1/tunnels`, and none of its endpoints accept Admin API keys. Each one requires an access token obtained through Workload Identity Federation (WIF) with the scope `workspace:manage_tunnels`. She exchanges for that token and sends it as a bearer credential:

```http
Authorization: Bearer <token>
```

Here `<token>` is the WIF-exchanged token. The request also needs `anthropic-version: 2026-10-21` and `anthropic-beta: mcp-tunnels-2026-06-22`. Tunnels in Claude Enterprise use their own tunnel credentials instead.